**The write succeeded, but nobody can connect**

Grace, a desktop administrator at a media company, scripted the first setup of her Claude Desktop deployment. The request came back successful, so she closed the ticket. Soon employees reported that their apps couldn't use the connection. Her JSON named the provider's address but said nothing about how users authenticate.

A write to the Admin API's `desktop_config` endpoint goes through the same server checks as a save in the Enterprise Admin Console. The console, however, checks more before it saves. An API write can therefore store a connection that users' apps can't use, and a successful response doesn't prove that the connection works.

Grace fixes it by putting every setting that her provider requires in the `config` field, including how users authenticate. She then POSTs the whole document again to `https://api.anthropic.com/v1/organizations/desktop_config`, with `config`, `status`, and `group_settings` all present.